Keeping requests encrypted all the way to an internal MCP server takes an extra step in Claude Enterprise, because an MCP tunnel's encryption from Anthropic stops at your proxy. After decrypting a request, the proxy sends it onward along a route, and a route that begins with `http://` sends it in the clear. The fix is to define the route with `https://` and to supply the certificate authority (CA) setting that such routes require in the proxy settings.